A developer writes a ticket-tagging service for a help desk and wants Claude Opus 5.5 to put little work into each label. She tries `thinking: {type: "disabled"}` and the Claude API returns a 400 beginning `"thinking.type.disabled" is not supported for this model.` She then tries `{type: "enabled", budget_tokens: N}` with a small `N` and gets the same error, this time naming `"thinking.type.enabled"`.

Claude Opus 5.5 rejects both forms at every effort level. The control that fits her goal is effort: she omits `thinking` and lowers `output_config.effort`.

Moving to a newer model would not restore either form. Claude Opus 5.6 and Claude Sonnet 5.6 return the same 400s, on Amazon Bedrock too, and both also reject `thinking: {type: "between_tools"}`.